The file `flagged-summary-saas.md` is a reference example for the contract-review skill in Anthropic's Small Business plugin, which lives in the GitHub repository anthropics/knowledge-work-plugins. It shows a worked sample of the skill's output. The contract under review is a made-up SaaS (software as a service) subscription agreement from a mid-size software vendor: 18 pages, on the vendor's template, governed by California law. The request that starts the review reads, "Review this SaaS agreement before I sign. We're a 12-person consulting firm."